**Which SSH hosts a wildcard entry matches**

The hosts `dev.example.com`, `a.dev.example.com` and `a.b.dev.example.com` all match the single entry `*.dev.example.com`, since a `*.` wildcard includes the base domain and every level of subdomain. `user@DEV.example.com` matches as well, on any port, because the comparison is case-insensitive, disregards a `user@` prefix and doesn't limit the port. Besides wildcards, an entry can be an IP address or an exact hostname. These are the matching rules of `sshHostAllowlist`, which controls SSH remote sessions in Claude Desktop on third-party (3P) from version 1.40609.0.